**Q: Here's my situation: someone joins a Zoom Video SDK session late, and other people already have their cameras on. How do I get those existing videos onto the latecomer's screen?**

Render them explicitly. For a mid-session join, the web Zoom Video SDK example in the partner-built Zoom plugin for Claude waits 500 ms so that all participants are loaded, then loops over `client.getAllUser()`. It calls `stream.attachVideo()` for every user whose `bVideoOn` is true and whose `userId` differs from the current user's, and appends each returned element to that user's container. The example runs this after its attempts to start video and audio.

```javascript
await new Promise(resolve => setTimeout(resolve, 500));

const users = client.getAllUser();
const currentUserId = client.getCurrentUserInfo().userId;

for (const user of users) {
  if (user.bVideoOn && user.userId !== currentUserId) {
    const element = await stream.attachVideo(user.userId, VideoQuality.Video_360P);
    document.getElementById(`video-${user.userId}`)?.appendChild(element);
  }
}
```